A strategy analyst is tired of writing long briefings to software before it produces anything useful, and she looks for what other research professionals say about their tools. David Boyle, founder of Audience Strategies, addressed that point in Anthropic's customer case study. His company produces the annual "State of Electronic Music" report and selected Claude after evaluating multiple AI models, citing its ability to handle complex research tasks. Boyle said Claude "feels smarter in ways that matter to our work—researching, thinking, making decisions, and understanding the world." On the effort of instructing it, he added: "With Claude, I rarely need to explain anything. It just works." These remarks are Boyle's own impression from his team's work, offered as part of the reason for the company's choice.